Kowalah, a Claude marketplace plugin for marketing team leaders, drafts working documents from a description of the current project. Its listing says the user tells it which project they are on, giving a campaign, an event or leads going cold as examples, and the plugin then drafts the plan, brief or reply.